`unrestricted` networking in a Claude Managed Agents (beta) cloud environment places no limit on the `web_search` and `web_fetch` tools, and self-hosted environments do not limit them either. Further restriction is configured on the agent instead of the environment: put `allowed_domains` or `blocked_domains` on the tool's entry in the agent toolset. Java and PHP spell these `allowedDomains` and `blockedDomains`, while C# and Go use `AllowedDomains` and `BlockedDomains`.